A project that targets an older Model Context Protocol revision, one in which a feature was still Active, can nonetheless find that feature's API flagged as deprecated in its SDK. That is deliberate: the flag gives forward notice of what a later revision has scheduled for removal. It appears because the marking attaches to the SDK API surface, whatever specification revision the consumer has chosen. The behavior is part of the Tier 1 SDK obligations in SEP-2596, created 2026-04-17 and Final.